An engineer building a warehouse inventory agent allowed two consultations with a stronger model. Her agent loop sends many HTTP requests per task, and she is puzzled that the fifth request reports `max_uses_exceeded` on its very first consultation. She is using the advisor tool of the Claude Messages API (beta header `advisor-tool-2026-03-01`), which lets an executor model ask an advisor model for guidance, with `max_uses` set to 2.

That cap is counted over a whole turn, and one turn may cover several requests. A request belongs to the same turn when it resumes after `pause_turn`, or when its last message holds nothing but `tool_result` blocks. Her loop kept returning stock lookups as tool results, so the two advisor calls from earlier requests had already used the allowance. She should size `max_uses` for the full turn. Resuming with a resumption token (Resumable Messages, beta) is the exception, counted per request.